Setting process-wide state is the only reason a hand-written test in the Anthropic Rust SDK gets its own file. Every other hand-written test belongs to a single binary, where each subject has a folder. A fake or fixture that is shared goes in `tests/common`. That single binary, as the CLAUDE.md of anthropics/anthropic-sdk-rust lays out, is `tests/helpers.rs`.